A client called ExampleClient, version 1.0.0, that speaks Model Context Protocol (MCP) version 2026-07-28 and declares empty capabilities can ask a server for its resource templates with the JSON-RPC message below. It identifies itself and its protocol version inside `params._meta`.

```json
{"jsonrpc": "2.0", "id": "list-resource-templates-example", "method": "resources/templates/list", "params": {"_meta": {"io.modelcontextprotocol/protocolVersion": "2026-07-28", "io.modelcontextprotocol/clientInfo": {"name": "ExampleClient", "version": "1.0.0"}, "io.modelcontextprotocol/clientCapabilities": {}}}}
```

The message is a `ListResourceTemplatesRequest`, whose method is `resources/templates/list`.